"All domains" is the broadest network option that Claude Team and Enterprise owners can select for code execution and file creation, the feature through which Claude runs code to build files. It gives Claude full internet access, except for domains on Anthropic's legal blocklist. The option provides maximum flexibility for file creation and analysis tasks, but it is also the riskiest choice, and owners should review the security considerations before enabling it.